**Doesn't noindex stop my shared Claude chat from being copied or archived?**

I heard that Claude's publicly shared chat pages are marked noindex. I take that to mean nobody can save or republish what's on them. Correct?

No. The "noindex" instruction on a shared Claude chat page only asks search engines not to show that page in their results. It doesn't prevent copying. Anyone able to view a chat through a public link (available on Free, Pro, Max, and Ultra plans) can copy the contents, screenshot them, or repost them. Third-party archive and scraping services may also store a copy of their own, and the noindex instruction on the original page doesn't govern those copies.